Each update that changes a Claude Managed Agent on Amazon Bedrock raises a counter that begins at 1. What the number means depends on the list being read: the beta List Agents endpoint shows the current revision of every agent, while a listing of a single agent's versions shows a different revision in each item. In both lists, that number is stored in the item's `version` field.